A retired schoolteacher is renewing her travel documents and has a good picture of herself already saved in her MegaScenes library. She would like to turn it into an official-style photo without going out to have a new one taken, and she wants her face left exactly as the camera captured it.

Passport & ID Photo, a plugin listed in the Claude marketplace at claude.com/marketplace/plugins/passport-id-photo, does this job. It starts from a photo that is in the user's MegaScenes library and makes a passport or ID photo out of it. According to the listing, "The face is not retouched." For the teacher, that settles both points: the input is the picture she already keeps in MegaScenes, and her features in the finished photo are the ones in the original.